**I resolved the review thread and the check still doesn't pass**

Resolving a review thread on a GitHub pull request doesn't always make the **Claude Approvals** check pass. Who resolved the thread matters, so find out whether your name is among those the policy lists for closing findings. Pushing a fix closes the finding, and so does having a listed person resolve the thread. The list to read is the one under the `findings` key in your Approvals policy.